A tool description, a system message or a file within an agent's reach can expose an eval's expected answer just as the prompt itself can, and a close paraphrase counts the same as the exact text. Few-shot examples are a frequent culprit, since they are often assembled by copying items out of the golden set. Whenever the Claude model being evaluated can see the answer in any of these places, the eval has label leakage.